**Reporting input that a custom tool cannot handle (TypeScript Claude Agent SDK)**

Suppose a unit converter tool is asked for a pair of units missing from its conversion table. The handler, the async function passed last to `tool()`, should describe the problem in words and flag the call as failed, so that Claude explains the failure to the user instead of reading it as an ordinary answer. The words go in a text block, and the flag is the `isError` field set to `true`.

```typescript
return {
  content: [{ type: "text", text: "Unsupported conversion: ..." }],
  isError: true
};
```